**We got Approved on our plugin in the Claude directory! I'm about to tell our users they can install it. Good to go?**

Hold the announcement. For a plugin bundle in the Claude directory developer portal, **Approved** means the version passed but isn't live yet. People can't install it at that point. A plugin is installable only once its status is **Published**.

Check the card under the status on the plugin's page at claude.ai/directory/manage. It says who publishes the version: an Anthropic reviewer, you, or the directory by itself. Whoever the card names acts next, so if it names you, the plugin is waiting on you to publish it. Tell your users once the status reads **Published**.